`source_type` on a Claude Enterprise group tells where the group came from and whether the Admin API can change it. The value `"direct"` marks a group made in claude.ai organization settings or through the API, and every group endpoint supports it. The value `"scim"` marks one provisioned by the identity provider, which owns it. Such a group is readable, but a rename, deletion or membership change returns 400.